At a drone-mapping company, one engineer calls the Claude API directly, another runs hosted agent sessions, and a third works in the terminal with Claude Code. Each wants a smaller model to do the routine steps and ask a stronger one at the hard decisions, and they assume they must write that handoff three times.

The pattern is the advisor strategy, in which a smaller executor model runs the loop and consults a frontier model for plans and corrections. It is available in three places:

- On the API, add the advisor tool, a beta feature, to the request.
- On Claude Managed Agents, give the session an advisor.
- In Claude Code, escalate hard decisions with the advisor tool, described at https://code.claude.com/docs/en/advisor.

An advisor can help only when the executor consults it, so each engineer should measure the consult rate on their own tasks.